# The Client of the Road Trip Planner Quickstart

The road trip planner in `anthropics/claude-quickstarts` (folder `managed-agents/roadtrip-planner`) is a Next.js chat with no chat framework and no database. It treats a Claude Managed Agents session, the server-side conversation that Anthropic runs, as a chat backend that is already resumable. Its client therefore has just three pieces, which live in `src/lib/use-managed-agent-session.ts` and `src/lib/transcript.ts`: one EventSource, the SDK's `accumulateManagedAgentsEvent` helper, and one fold that turns the event array into renderable turns.

The EventSource connects to `/api/stream`, a thin proxy of the session's server-sent events (SSE) tail that holds the API key on the server. Reconnecting is the browser's job. Each connect begins by re-fetching the event log, because the stream is a tail, not a replay, and previews are never persisted. This habit alone lets a page reloaded mid-answer show what streaming had shown.

Previews are early, speculative events interleaved with the buffered event log. In the browser, `accumulateManagedAgentsEvent` folds `event_start` and `event_delta` previews into a single `agent.message` snapshot that grows as text arrives. When the buffered event with the same id lands, it retires that snapshot. The matching ids keep the rendered part from jumping.

Previews have a narrow reach. They cover `agent.message`, as text deltas, and `agent.thinking`, as a start signal only, and only on the session's primary thread. Tool calls and subagent threads come through as buffered events. For that reason the critique from the quickstart's second agent, the Plan reviewer, appears whole rather than token by token.